Start from what your workload requires when deciding how to authenticate to Claude in Amazon Bedrock (`bedrock-mantle`). A tool with no ability to sign requests points to a bearer token, the least preferred option. Sign-in federated through an identity provider, where a 12-hour maximum session is acceptable, points to IAM assumed roles. A need for the most secure access that is also long-lived points to the recommended path: a Bedrock service role with AWS-managed keys.